A trivia-quiz publisher needs every agent sandbox shut down before swapping versions on Kubernetes. The developer's first idea is to delete those pods and move on.

In a rollback of self-hosted Claude Managed Agents, the dispatcher is stopped first. It's the component that manages sandboxes. Scale it to zero, wait up to two minutes for its running pods to go, and then delete the sandbox pods:

```bash
kubectl -n cma scale deployment cma-dispatcher --replicas=0
kubectl -n cma wait --for=delete pod -l anthropic.com/role=dispatcher \
  --field-selector=status.phase=Running --timeout=2m
kubectl -n cma delete pod -l anthropic.com/role=sandbox
```

Run the three commands once per environment, with that environment's namespace after `-n` in place of `cma`. If a tool such as Argo CD manages the deployment, its automated sync must already be off, or it can restart what was stopped. Stopping the servers comes next.